**Q: Where does `cache_control` go when contextualizing chunks: on the document, the chunk, or both?**

It goes on the document only. The `situate_context` function in the Claude Cookbook contextual retrieval guide (September 13, 2024), written with the Anthropic Python SDK, sends one user message with two text blocks:

```python
def situate_context(doc: str, chunk: str) -> str:
    response = client.messages.create(
        model=MODEL_NAME,
        max_tokens=1024,
        temperature=0.0,
        messages=[
            {
                "role": "user",
                "content": [
                    {
                        "type": "text",
                        "text": DOCUMENT_CONTEXT_PROMPT.format(doc_content=doc),
                        "cache_control": {"type": "ephemeral"},
                    },
                    {
                        "type": "text",
                        "text": CHUNK_CONTEXT_PROMPT.format(chunk_content=chunk),
                    },
                ],
            }
        ],
    )
    return response
```

`DOCUMENT_CONTEXT_PROMPT` wraps the full document in `<document>` tags, and the `ephemeral` marker on that first block turns on prompt caching for it. `CHUNK_CONTEXT_PROMPT` holds the chunk plus the request for a succinct situating context, and carries no `cache_control`. `MODEL_NAME` is your chosen Claude model.